**N26 and Claude: when did it start, and how far did it spread in year one?**

The work began in 2024. Within the first year, the European digital bank N26 had integrated Claude into more than 15 internal applications, and its AI initiatives grew fivefold, according to Anthropic's customer story about the bank. The story says the deployments span the full customer service lifecycle, and that N26 was working toward a goal of 70% automation in targeted areas.